`/fix-js-globals` and `/fix-xml-globals` are two skills in the UI5 Modernization plugin, a claude.com marketplace listing for SAPUI5 and OpenUI5 apps, and both handle global namespace elimination. A third skill, `/fix-deprecated-controls`, handles deprecated control replacement. They are among the plugin's 19 fix skills, each of which uses the UI5 linter for both detection and verification.